A project coordinator at a construction firm tries to sign in to the scheduling tool from Claude in Outlook. The attempt fails, and when a help-desk technician asks for the message, she finds none in the list.

The firm deploys the Claude for M365 add-ins through Amazon Bedrock, and the scheduling tool is a connector, an MCP server that the admin configured. When "Connect" ends in an error, the error appears on the card that "Connect" opens, not in the connector list, so the technician has her read it from that card.

Diagnosis then covers two servers. The admin compares the MCP server with the add-in's OAuth sign-in requirements, and compares its authorization server with the add-in's CORS requirements for connectors. CORS is the browser's check on cross-origin requests.